# Self-test: App Attest with Claude on Apple platforms

App Attest is Apple's service for proving that an installation is a genuine build of a registered app. Claude for Foundation Models, the beta Swift package for the Foundation Models framework in the OS 27 betas, can authenticate with it. An app integration is the app's registration in the Claude Console.

**1. What does setup require?**
The admin role in the Claude Console organization, the Apple Developer Team ID, and the App Attest capability, added to the app target under Signing & Capabilities in Xcode.

**2. Will this code authenticate in the Simulator?**

```swift
ClaudeLanguageModel(name: .sonnet5, auth: .appAttest(clientID: "clid_..."))
```

No. App Attest needs a physical device with a Secure Enclave. Use `.apiKey` in the Simulator, for development only.

**3. An integration bills the wrong workspace. Can it be moved?**
No. Each integration belongs to one workspace, fixed at creation. That workspace can't have Anthropic Human Review turned off, because App Attest doesn't work there.

**4. Who calls Apple's `DCAppAttestService`?**
The package. At the app's first use of Claude on a device, it requests a challenge from Anthropic, attests the device, and exchanges the verified attestation for an access token. It also requests new tokens as they expire.

**5. How is a compromised app stopped, and can that be undone?**
On the Claude Console's App integrations page, which covers every workspace in the organization, open the row's More actions menu, select Revoke and confirm. Outstanding tokens are revoked and devices can't get new ones, for every bundle ID in the integration. It is permanent: access returns only with a new integration and an app updated to its client ID.